A grant-writing tool produces lengthy drafts, and its developer is planning two reliability upgrades for the next release: turning on `resumption` for those requests, and having declined requests answered by another Claude model with no retry code in the app.

The second goal points to client-side fallback, a beta SDK middleware that is set once on the client and resends a refused Messages API request to the next model in a list. The first goal is Resumable Messages. The two can't be combined. The middleware doesn't work with `resumption` turned on, and it doesn't work with the automatic resume in the SDK helpers either.

So the developer has to choose for each request. Requests that go through the middleware use neither form of resuming. For custom logic, the alternative to the middleware is writing the retry by hand with fallback credit.